Trying to change rate limits on an archived Claude workspace gives a 400 error, the same status that an invalid request gets, and not a 404. The 404 status covers two other situations: no workspace is found for the given ID, or the rate limit group named by `rate_limit_id` is one the workspace can't use. A 404 therefore means you should check both path IDs. These are the error rules of the Set Workspace Rate Limits endpoint in the Rate Limits API, part of the Admin API.